**I gave my Managed Agents session two outcomes to work toward. Where can I see how each one is tracking?**

Check the `outcome_evaluations` array on the session object in the beta Managed Agents API. It holds evaluation state per outcome, with one entry for every `define_outcome` event sent to the session, so two such events give you two entries.

You can tell them apart by `outcome_id`, an `outc_` ID that the server generates, and by `description`, which states what the agent should produce. The `iteration` number shows which revision cycle the outcome is on. It is 0-indexed, so an `iteration` of 0 is the first cycle and 1 is the second. Outcomes can be sent at creation as `user.define_outcome` events in the `initial_events` parameter of `POST /v1/sessions`.